Permission policy `auto` in Claude Managed Agents (beta) takes your intent into account: `user.message` events that your client sends can lead the server to allow a tool call it would otherwise deny. In a multiagent session, a subagent's thread contributes nothing to that intent. Your client doesn't post messages in that thread, and whatever the primary thread's agent (the agent on the session-level thread) tells the subagent is not counted as coming from you.